The Claude Science desktop app on a Mac, since closed, handled updates differently in its two modes. In a browser tab, it checked in the background, showed **Update available**, and made update connections through the app's own proxy settings. In its own window, it downloaded updates by itself and installed them when the app quit, and those connections used the proxy in macOS network settings and the certificates that macOS trusts.